An engineer running a museum's visitor chatbot wants two things: today's opening hours added before each question reaches the model, and a counter updated once the bot has finished answering. Both jobs fit hooks in the Claude Agent SDK, which are functions the SDK calls on lifecycle events.

`UserPromptSubmit` fires when a user message is about to go to the model. Its common uses are injecting context and audit logging, so the opening hours belong there. `Stop` fires when the agent turn completes, and it is commonly used for cleanup and metrics, which suits the counter.

In Python, each hook function is wrapped in a `HookMatcher` and listed under its event name:

```python
options = ClaudeAgentOptions(
    hooks={
        "UserPromptSubmit": [HookMatcher(matcher=None, hooks=[add_hours])],
        "Stop": [HookMatcher(matcher=None, hooks=[count_turn])],
    },
)
```